While debugging a stubborn plugin test, Yusuf looked at his cheat sheet of common settings such as `--runs` and `--threshold` and wondered whether the command offered anything more.

It does. `claude plugin eval`, the Claude Code shell command that runs a plugin's test cases and scores them (v2.1.269 or later), accepts further options beyond the ones most runs use. They include `--case`, `--tag`, `--output-dir`, `--report`, `--allow-real-servers`, `--keep-temp`, and `--verbose`. The complete set is available from the built-in help:

```bash
claude plugin eval --help
```

If Yusuf decides to use `--tag`, he should write the target before it, because a target that follows `--tag` can be read as a tag.